**Q: Can I manage skills, CLAUDE.md and output styles from the Claude Code panel in VS Code?**

Yes. Type `/` in the prompt box of the Claude Code VS Code extension to open its command menu, then pick the matching entry. Each needs a minimum extension version:

- `/skills` changes a skill's visibility (v2.1.280 or later).
- **Instructions** opens or creates the CLAUDE.md files Claude reads (v2.1.274 or later).
- **Output styles** lets you pick an output style (v2.1.257 or later) or build a custom one (v2.1.261 or later).

An extension between v2.1.257 and v2.1.260 therefore meets the requirement for picking a style but needs an update before you can build one.